An impatient first attempt left mobile developer Sun-hee with two PowerShell windows open, and her second try at installing Claude Code on Windows ends in `Failed to download binary: The process cannot access the file ... because it is being used by another process`. She suspects her Wi-Fi.

The message points to a locked file. Claude Code's PowerShell installer was unable to write to its downloads folder, `%USERPROFILE%\.claude\downloads`. Two causes are usual: an earlier install attempt that hasn't exited, or antivirus software scanning a partly downloaded binary in that folder.

Sun-hee closes the other installer window, lets any antivirus scan release the file, removes the folder and installs again:

```powershell
Remove-Item -Recurse -Force "$env:USERPROFILE\.claude\downloads"
irm https://claude.ai/install.ps1 | iex
```